Tomás, an indie game developer, expected an AI tool to shrink his workload across the board. A month in, some tasks go faster, yet his weeks feel as full as before, and he wonders whether he is using it wrong. The Production Lens lesson in Claude Academy's AI Fluency for Creative Work course explains the pattern. Production constraints are the baseline costs of creative work, namely Time, Effort and Resources, and technology rarely just reduces or removes them. It rearranges them. A tool can lower one cost, raise another, shift a third to a different place, and introduce costs that did not exist before. Tomás gets a truer picture by checking his project for all four effects rather than counting only the savings.